**Bringing claude.ai skills and plugins into the terminal**

Skills and plugins that a user has enabled on claude.ai carry over to Claude Code terminal sessions signed in with the same account, starting with version 2.1.275. A change to a file in the synced account-skills folder is not saved to the account, so the results of the Write and Edit tools for those files state this and explain how to save the change. Anyone who does not want the syncing can opt out with `syncClaudeAiSkills: false` or `syncClaudeAiPlugins: false`.